**Thinking tokens and time to finish**

Thinking tokens, which Claude generates while reasoning, are output tokens for latency purposes. On the Claude API the model produces output one token at a time, so a token of thinking adds to a response's time to finish in the same way that a token of visible text does. The reverse also holds: every token that goes unwritten, whether it would have been thinking or part of the reply, comes off the total wait.